**"Claude is off in channels shared across your Slack workspaces"**

In a Slack Enterprise Grid, this Claude Tag notice can appear in a channel that several workspaces share. An admin who responds by enabling that one channel will find that the notice stays, because a channel's own switch can't remove it. The setting behind the notice sits on the **Slack** page, which an Owner or Claude Tag admin reaches by choosing the **Slack** row, rather than the channel, on the **Channels** tab of Claude Tag admin settings. The switch to turn on there is **Respond in all channels**.